Anthropic's financial services agent templates are a set of ten ready-to-run agents, announced in the Claude changelog on May 5, 2026, under the title "Ten ready-to-run agents for financial services." They give firms a working agent as a starting point for some of the most time-consuming work in financial services. The changelog entry lists the templates under the Plugins feature and the Finance department.